**Q: I'm new to Claude Code. Where can I see which plugins come with it, and can I get rid of those faint "Try …" suggestions in the empty prompt?**

Both are in the `/plugin` command as of Claude Code 2.1.333. That version added a Built-in tab to `/plugin`, which lists the built-in plugins by group under plain names. The tab also shows the ones that your organization's settings lock on or off.

The faint suggestions are the example prompts that appear as a dim line when the prompt is empty. The same release added a switch in `/plugin` called "Example prompts", and it turns the "Try …" examples off.